**`Federation.Rules.Workspaces.List` and `.Add` (Anthropic Go SDK)**

`client.Organization.Federation.Rules.Workspaces.List` in the Anthropic Go SDK takes a federation rule ID and an `anthropic.OrganizationFederationRuleWorkspaceListParams` query. It calls GET /v1/organizations/federation_rules/{federation_rule_id}/workspaces and returns `*pagination.PageCursor[anthropic.FederationRuleWorkspace]`. `client.Organization.Federation.Rules.Workspaces.Add` takes the rule ID with an `anthropic.OrganizationFederationRuleWorkspaceAddParams` body, POSTs to that path, and returns a single `*anthropic.FederationRuleWorkspace`.

```go
client.Organization.Federation.Rules.Workspaces.List(ctx context.Context, federationRuleID string, query anthropic.OrganizationFederationRuleWorkspaceListParams) (*pagination.PageCursor[anthropic.FederationRuleWorkspace], error)
client.Organization.Federation.Rules.Workspaces.Add(ctx context.Context, federationRuleID string, body anthropic.OrganizationFederationRuleWorkspaceAddParams) (*anthropic.FederationRuleWorkspace, error)
```